A Claude Code background session working in a directory that isn't a git repository could be left unable to edit files when one of its hooks failed. Version 2.1.203 removed that block, so file edits could proceed despite the failure. The hook concerned is `WorktreeCreate`, and the sessions are those dispatched through agent view, which is in research preview.